Beatriz has managed Cowork's event content laptop by laptop, and now the organization-wide checkboxes have appeared in her admin settings. She plans to tick one box and save, without touching the devices.

Before saving, she should check what the devices' `otlpContentCapture` keys list. In Cowork monitoring (Team and Enterprise plans), a session that follows both the **Content capture** checkboxes and the key carries only what both include. Her selection needs each category the keys list, or sessions from those devices carry less content than before. If the keys list `userPrompts` and `toolDetails`, she selects **User prompts** and **Tool inputs** in **Organization settings > Data and privacy**.

One category can't be matched: `toolContent` has no checkbox, so any saved selection leaves it out. Devices whose keys list it lose that category once she saves.